**Linking our AWS account in the Verification Portal for Bedrock ZDR went wrong. What can I retry myself, and when do I need Anthropic?**

That depends on what failed while setting up zero data retention (ZDR) for end customers on Amazon Bedrock.

You can handle two cases on your own. If the admin's 10-minute window expired, request access in AWS again. If the account turns out to be linked to another organization and that organization holds your user profiles, request access again and sign in to that one.

The other two go to your Anthropic account team: an account linked to an organization that doesn't hold your user profiles, and a portal that doesn't display the terms.